**A while back I added a bubblewrap AppArmor profile on Ubuntu to get Bash sandboxing working in Claude Code. How do I undo it?**

Run this command, then restart your computer:

```bash
sudo rm -f /etc/apparmor.d/bwrap /etc/apparmor.d/disable/bwrap-userns-restrict
```

The first path is the profile you added, which allows user namespaces for `/usr/bin/bwrap`. The second path is the link that disables Ubuntu's own `bwrap-userns-restrict` profile, so deleting it re-enables Ubuntu's profile if you had disabled it. The restart here is of the whole computer. Until your profile is removed, programs other than Claude Code can also use bubblewrap to bypass Ubuntu's security restriction on user namespaces.